Mei is a data analyst at a professional association that holds member workshops in Zoom meetings embedded in its website. The developers tell her that every member now joins with an identifying value attached. Her question is where she will find that value afterwards.

What the developers added is a tracking ID, set through the `trackingId` option when a user joins with the Meeting SDK Web, and used to identify users across sessions. According to the Meeting SDK Web reference of the partner-built Zoom plugin in Anthropic's knowledge-work-plugins repository, tracking IDs appear in three places: meeting participant reports, dashboard analytics and webhook payloads.

Mei can therefore look for the IDs in the participant reports for each workshop and in the dashboard analytics. The developers will also see them in the webhook payloads.